**Is there a Claude plugin that helps me build my own MCP server?**

Yes. MCP Server Dev, whose commands use the name `mcp-server-dev`, is listed in the Claude plugin marketplace. It supplies skills for designing and building servers for MCP, the Model Context Protocol, so that they work with Claude. The plugin guides you through the choice of deployment model, with remote HTTP, MCPB bundles and local servers among the options. It also covers patterns for designing your server's tools, authentication, and interactive MCP apps, which are servers that come with embedded UI widgets.